Lazy validation of a Claude API response against its expected shape is one capability that the Anthropic Java SDK gets from how it models fields. The same design lets the SDK tell "not present" apart from "present and null," and it allows developers to use undocumented API functionality. All three come from representing fields as `JsonField<T>` instead of as plain `T`.